Language learners using a Spanish tutoring app can tap "explain in depth" at any point. The developer's workaround starts a fresh conversation at a stronger setting, which abandons the running lesson. Per-message effort in the Claude Messages API fits better. Effort is the level of work Claude puts into a response, and the per-message form sets a new level through a `system` message placed in the `messages` array, using a per-message `output_config`. Its advantage is that the prompt cache survives the change. Only some models support it, so the developer has to confirm support first. Claude Sonnet 5.5 does, on supported platforms, when it runs adaptive thinking, its default mode. If the app sends `thinking: {"type": "between_tools"}` to Claude Sonnet 5.5, a per-message `output_config.effort` at a different level fails with a 400 error.